A customer that holds a Microsoft Azure commitment can have its use of Anthropic's models count toward that commitment, provided the usage runs through Microsoft Foundry. The same usage also appears on the customer's Azure invoice. This works because the Claude models offered in Microsoft Foundry are eligible for MACC, the Microsoft Azure Consumption Commitment, an arrangement that Anthropic calls unified procurement.